Credits or a contract of its own are needed before a staff-use organization created in Anthropic's Verification Portal can send requests to Claude. Companies that use US-only inference should also verify the setting on each of that organization's workspaces ahead of the first request. Both checks go with the last stage of getting Enterprise Frontier Safeguards (EFS, in beta) for an internal organization: setting it up in a new workspace, once the link exists and any Legacy zero data retention copy is done.